**Moving a tool from the beta tool runner to my own loop in Go. Where does my tagged input struct plug into the definition?**

It doesn't need to. The beta runner generates a schema from `jsonschema` struct tags, but a manual loop in the Claude Go SDK describes a custom tool with `anthropic.ToolParam`, whose input schema is written as a map:

```go
addTool := anthropic.ToolParam{
    Name:        "add",
    Description: anthropic.String("Add two integers"),
    InputSchema: anthropic.ToolInputSchemaParam{
        Properties: map[string]any{
            "a": map[string]any{"type": "integer"},
            "b": map[string]any{"type": "integer"},
        },
    },
}
```

Each key in `Properties` names an argument, and its value is another map describing that argument. No struct tags are involved in the definition.